**Claude returned `end_turn` while my job was still running. Did it give up?**

*So I marked a tool call as `"running"`, expected Claude to call `wait`, and it just wrote a few sentences and stopped. Is something broken?*

Nothing is broken. When you use async tools on the Claude Messages API, Claude may end its turn while a call is still in progress. It might be reporting on one call while a second one runs, or answering the user. You can recognize this response by a `stop_reason` of `end_turn` and the absence of any tool call. Treat it as an ordinary step in the conversation. The work isn't over, and you still send the running call's result in a new `user` message once it's ready.